**I can never remember whether a given cloud wants the user profile ID in a header or in the body. Is there tooling that gets this right for me?**

Claude Code has a subcommand for it:

```
/claude-api user-profiles
```

It adds user profiles to your code, and the code it writes puts each user profile ID where your cloud platform expects it. For Amazon Bedrock, that is the request body. For Claude Platform on AWS, it is the `anthropic-user-profile-id` header.

Linking isn't part of what the subcommand does. It doesn't link accounts, projects or organizations, so that work stays with you. On Amazon Bedrock, for example, you still link each AWS account that sends user profile IDs to the organization that creates your profiles.